**`after_id` and `before_id` on List Message Batches**

`after_id` and `before_id` are optional string query parameters of the Claude API's List Message Batches endpoint, `GET /v1/messages/batches`. Each one takes the ID of an object to use as a cursor, which is a position marker for pagination. With `after_id`, the endpoint returns the page of results immediately after that object. With `before_id`, it returns the page immediately before that object.

```
GET /v1/messages/batches?after_id=msgbatch_013Zva2CMHLNnXjNJJKqJ2EF
```